**Subpoena-triage deadlines: which dates, and where do they come from?**

Four dates appear under "Deadlines (calendar these)" in the memo template of the subpoena-triage skill from Anthropic's claude-for-legal repository. They are the response deadline, the objection deadline with a rule and pinpoint cite, a meet-and-confer date that typically falls before the objection deadline, and the production date. All four come from the rule research done in Step 0 of the skill's workflow.

The response, objection and meet-and-confer dates each carry an `[SME VERIFY]` tag. That tag calls for confirming the rule, the variant and the computation for the particular forum and subpoena type, because state variants and local rules differ.